When scientists regard AI as extra work instead of relief from work, adoption becomes especially hard for organizations that have left change management as an afterthought. The underlying reason is that installing technology is not enough in science, since the people and their scientific workflows must change along with it. This argument is made by Anthropic in Step 1 of its Enterprise AI Transformation Guide for Life Sciences.